Giving, requesting and querying feedback in Windmill from Claude is matched by a group of feedback tools. For feedback itself there are `feedback_create`, `feedback_edit`, `feedback_delete` and `feedback_query`. For feedback requests there are `feedback_requests_create`, `feedback_requests_cancel` and `feedback_requests_query`. Two more names, `feedback_load_visibility_setting` and `feedback_shoutouts_load_config`, complete the set. They are all listed for the Windmill HR connector.